Commits authored by `Claude` with the address `noreply@anthropic.com` show that a self-hosted Claude Managed Agents server is using its default Git author values. To put a different author on the agent's commits, supply both a name and an email address, since the pair has to be configured together. The name goes in `git.commit_author_name` (`CMA_GIT__COMMIT_AUTHOR_NAME`) and the address in `git.commit_author_email` (`CMA_GIT__COMMIT_AUTHOR_EMAIL`).